An astronomy club's observing planner recommended a nebula that never rose above the horizon that night. The app splits its work among several agents, and the developer has been reading the main feed for clues. It shows that the target-picking agent started and finished, but little about how it chose.

In a multiagent session of Claude Managed Agents (beta), each agent works in its own session thread. The session-level stream is the primary thread, a condensed view to which only critical events are proxied. One agent's reasoning and tool calls are found on that agent's thread, by streaming its events or listing them. The bad pick already happened, so listing fits. In the Python SDK, with `thread` as the target picker's thread:

```python
for event in client.beta.sessions.threads.events.list(
    thread.id,
    session_id=session.id,
):
    print(f"[{event.type}] {event.processed_at}")
```